Responsibly transforming how software is created and delivered to customers is the stated goal of one company's AI effort in an Anthropic customer case study. The study says that effort is built on values the company holds in common with Anthropic, centered on developing AI that is helpful, honest and harmless. The company is the Japanese technology firm Rakuten, and the effort is its AI journey with Claude Code, Anthropic's AI coding tool.